**My shop sells printable planners and SVG files, nothing gets posted. Am I right that Create Listing for Etsy has something for downloads?**

You are. The Create Listing for Etsy plugin in the Claude marketplace includes a skill named `digital-listing`, which creates an Etsy listing for a digital download. The examples it names are a printable, a template, a pattern, an SVG and a planner, so both of your product types are covered. Listings made this way have clear file details and no shipping. The skill is used when the buyer receives files instead of a parcel, which describes your shop's products.